The "Extra inputs are not permitted" error for thinking is a Claude API 400 `invalid_request_error` with this template:

```text
thinking.{type}.{field}: Extra inputs are not permitted
```

Its dotted path works as a pointer. The `{type}` slot holds the thinking type that the request chose, either `"disabled"` or `"between_tools"` (accepted only by Claude Sonnet 5.5). The `{field}` slot holds the unwanted field, which is `display`, `budget_tokens` or `block_binding`. Removing these fields from the `thinking` object, so that `type` is sent alone, resolves the error.